An audit associate named Lucas tracks which contracts he has tested on sticky notes and colored highlights. His manager cannot decode the colors and wants the progress visible in the contract list itself.

Claude in Excel adds columns and formatting when the user describes them, including status indicators, legends and new calculations. Lucas opens the sidebar in his workbook and types the request in ordinary words:

```
Add a check mark column showing testing status for each contract. Use ✓ for tested, IP for in progress, and NP for not yet started. Add a legend at the bottom.
```

Claude builds the testing-status column and places the legend below it, so the manager can read ✓, IP and NP without asking. A new calculated column works the same way: Lucas describes what he needs and Claude adds it.